A "Contribution," as the Anthropic SDK for Rust's Individual Contributor License Agreement v2.2 defines it, is any original work of authorship that the Contributor intentionally submits to Anthropic, PBC for inclusion in, or documentation of, any of the products the company owns or manages. Modifications or additions to an existing work are included. The agreement calls those products the "Work."